Signing in with offline access on one device ends the same user's tokens on every other device, which shapes how an app using Sign in with Claude (beta) recovers from a failed refresh. Offline access is the approval that lets the app keep its access. An app holding tokens on both a laptop and a phone, for example, can show a signed-out state and wait for the user to begin the new sign-in. The failure that triggers this handling is `invalid_grant`: whenever a refresh returns it, treat the user as signed out and send them to sign in again with offline access.